**Checking what the Expo plugin covers**

A team lead at a fitness startup has a long list for the next quarter: new screens, styling, a few server endpoints, automated builds and two store releases. Before recommending a Claude plugin to his engineers, he wants to know how much of that list it touches.

The marketplace listing of the Expo plugin for Claude, on claude.com, names its topics. It says that the plugin covers UI development with Expo Router, SwiftUI and Jetpack Compose components, Tailwind CSS setup, API routes, data fetching, CI/CD workflows, App Store and Play Store deployment, SDK upgrades, DOM components, and dev client distribution.

He can match these against his list. Screens fall under Expo Router and the component topics, styling under Tailwind CSS setup, endpoints under API routes, automated builds under CI/CD workflows, and the releases under App Store and Play Store deployment.